**Is showing something earlier always free?**

*Surely a display option only affects what's on screen? I assumed the thinking `display` field on the Claude API couldn't possibly slow anything down.*

That assumption is unsafe. The `display` field, part of the thinking configuration, chooses what streams while the model thinks, and a display setting can push back the moment the answer itself arrives. You might put readable content in front of the user sooner and still deliver the reply later.

Compare three timings before and after the change: time until anything is visible, time to first text of the answer, and time to finish. If the first improves while either of the other two gets worse, you have a tradeoff to weigh for your product. Include an eval run before shipping.